# Our classification or a supplier's?

Documents at an electric bus maker come from its own staff and from suppliers who tag files in their own Microsoft tenants. A developer wants the service that screens Claude uploads to tell the two apart.

Inference hooks (Claude Enterprise only) supply this through file checks (beta). In the file frame sent to the AI security server, each entry in `sensitivity_labels.labels` with `type` `"mip"` is a Microsoft Purview Information Protection label:

```json
{
  "type": "mip",
  "label_id": "33333333-3333-3333-3333-333333333333",
  "entra_tenant_id": "44444444-4444-4444-4444-444444444444"
}
```

`label_id` is the label's GUID in lowercase with no braces. `entra_tenant_id` is the GUID of the tenant that the label names, formatted the same way, so stored comparison values need that form too. It is `null` when the label doesn't name exactly one tenant as a GUID, a case the rule must handle. These values report only what the file says.